**Explaining a 30% sales drop**

Grace, a sales director, must report on why her team's numbers dropped 30% last quarter. Everyone in the office blames a competitor's discount, and she worries that an analysis from Claude would settle on an equally obvious explanation.

Process steps fit this case. They are specific steps in the prompt that control how Claude arrives at its answer. Claude Academy's Claude with Amazon Bedrock course uses this kind of sales question to show that steps ensure Claude considers multiple angles instead of jumping to the first obvious explanation. The angles it names are market conditions, individual performance, organizational changes and customer feedback. Grace can give each one a step:

```
Analyze why our sales team's numbers dropped 30% last quarter.

1. Review market conditions
2. Examine individual performance
3. Consider organizational changes
4. Review customer feedback
```